**`cache: true` in `$.model.complete`**

`cache: true` sets a prompt cache breakpoint in a Claude Code mod's `$.model.complete` call. Pass `prompt` (or `system`) as an array of `{ text }` blocks and put the flag on the last static block; Claude Code sends that block with the API's `cache_control` field. Arrays of blocks require Claude Code v2.1.292 or later. Earlier versions reject an array in `prompt` with an error ending in `takes { model, prompt } (host check)`, and they leave an array in `system` out of the request.

```javascript
// RULES is a string of your own
const r = await $.model.complete({
  model: 'haiku',
  prompt: [{ text: RULES, cache: true }, { text: e.args }],
})
```